Shutting down all AI Companion features from an app built on the Zoom Meeting SDK for Windows involves two checks and one decision. In the Zoom plugin's example (partner-built, in Anthropic's knowledge-work-plugins repository), the app asks the `IMeetingAICompanionController` whether the operation is supported with `IsTurnoffAllAICompanionsSupported()`, and whether it can be done with `CanTurnOffAllAICompanions()`. The decision is whether to keep or delete meeting assets, held in a bool named `deleteAssets`. That bool is the argument to the call that does the work, `TurnOffAllAICompanions`:

```cpp
bool deleteAssets = false;  // Keep or delete meeting assets
aiCtrl->TurnOffAllAICompanions(deleteAssets);
```